The banner "Sign-up failed: Failed to enable OutboundWebIdentityFederation" reports a timing problem during sign-up for Claude Platform on AWS, the Anthropic-operated Claude offering that you reach through an AWS account. It can show up the first time you submit the Sign-up page in the AWS Console. The IAM enablement behind it sometimes needs a moment before it takes effect. To get past the banner, click **Continue** a second time.